# Pre-release checklist for PHP services that use Claude Message Batches

Run through these checks before shipping code that submits message batches (many Messages requests sent together) with the Claude API PHP SDK. Each item names something to search for in the codebase and the reason it matters.

**1. Search for `customId`.** There should be no match among request keys. The SDK transmits that key exactly as typed, which leaves the request without a `custom_id`. Replace it with `customID` or `custom_id`.

**2. Search for `->results(`.** A call to `$client->messages->batches->results()` targets a method that is not there. Batch output comes only from `resultsStream($batch->id)`, consumed in a `foreach` loop.

**3. Search for counters inside the results loop.** A line such as `$requests[$i++]` assumes that the first entry answers the first request. Results can come back in any order, so `'req-2'` may show up ahead of `'req-1'`. Use `$entry->customID` as the lookup key.

**4. Search for unguarded `->result->message`.** Every such access belongs under a check that `$entry->result->type === 'succeeded'`. An entry can also be `'errored'`, `'canceled'` or `'expired'`, and the service should record those outcomes somewhere.

This collection loop uses the right method, keys everything by ID and guards the message:

```php
$messagesById = [];
$unsuccessful = [];

foreach ($client->messages->batches->resultsStream($batch->id) as $entry) {
    if ($entry->result->type === 'succeeded') {
        $messagesById[$entry->customID] = $entry->result->message;
    } else {
        $unsuccessful[$entry->customID] = $entry->result->type;
    }
}
```

Items 1 and 3 depend on each other: matching by ID is the reliable link between a result and its request, and it needs the ID key to be spelled correctly at submission.